# How to fill in the address fields when connecting an authorization server to Claude Tag

Federated agent access lets Claude act in Slack channels under your organization's agent identity. One connection type is an authorization server, which issues access tokens from its token endpoint. Federated connections need an Anthropic-hosted environment, and Claude can't use them in a self-hosted one.

**1. Enter the Token endpoint.** Give a full HTTPS URL of no more than 256 characters (current behavior, may change). A path is optional. Leave out any port, query, fragment, user name, password, spaces, or special characters. The host follows the same rules as a gateway address, and a trailing slash is dropped.

**2. Decide on the issuer identifier before you connect.** It determines the token audience. If you enter one, it must be an HTTPS URL on the token endpoint's host that obeys the same address rules, and the audience is that value as you typed it. If you leave it empty, the audience is exactly the token endpoint URL. You can't change the audience after the server is connected.

**3. Add Resource and Scope if you need them.** Both are optional. **Resource** is an absolute URI without a fragment or spaces, up to 256 characters. **Scope** is a space-separated list of scope words without quotes or backslashes, up to 256 characters in total. These rules are current behavior and may change.

**4. List the Allowed API hosts.** The token endpoint's own host can appear here only when two conditions hold. The endpoint's address must have a folder of its own, such as `/oauth2` in `https://auth.example.com/oauth2/token`, and you must also list **Allowed API paths**.